Moving the end of a time range later, or removing one of its two limits, clears a bounds error on the local session list of the Claude Platform Compliance API. The error is a 400 `invalid_request_error` raised when the upper `created_at` bound does not come after the lower one. Identical bounds are tolerated for a single pairing, `created_at.gte` together with `created_at.lte`. The message identifies the two parameters in conflict, as in `created_at.lte must be at or after created_at.gte.` or `created_at.lt must be strictly after created_at.gte.`